Credentials for managing linked customers in Claude Platform OAuth (beta) come in three kinds:

- **Operator service account access token**, from Workload Identity Federation: checks a customer's status and calls the unlink endpoint. Its federation rule must have the `workspace:developer` scope, which is the default.
- **Client authentication**: unlinks a customer through `auth.claude.com`. The client assertion is a JWT for the app's **Expected audience**.
- **Admin API credential**: reads usage from your back end.